When an audit of a Claude Tag Bundle turns up an allow or block rule that should go, first consider that Claude's network access may grow once the rule is gone. If removal is still right, pass the rule's ID (it starts with `apr_`) together with the ID of its Bundle (it starts with `capp_`), then print the ID that comes back. In the Claude Tag API, a beta restricted to Claude Enterprise organizations, the rule is a domain entry and the Python SDK call is `client.beta.organization.claude_tag.bundles.domains.delete`:

```python
client = anthropic.Anthropic()

deleted = client.beta.organization.claude_tag.bundles.domains.delete(
    "apr_01Tk7mWb4XcQ9dF2yLs8Vn3e",
    bundle_id="capp_011CZkZjLP1cWxj5EtMmdgbq",
)

print(deleted.bundle_domain_id)
```